With more than one Docker Compose host behind a Claude Enterprise MCP tunnel, the new server certificate has to reach all of them after setup adds a certificate authority (CA) and you switch to it. The first host begins serving the certificate, and the tool call test has to wait until the others hold it too. The step that gets it there is copying the new certificate to each added host, and it applies only if you added hosts.